How long do the saved notes last? A developer building a crossword-setting assistant wants it to remember used clues from week to week and to drop lists that nobody has opened in ages. He wonders who decides when those lists disappear.

With the Claude memory tool, he does. The tool gives Claude a directory of files under `/memories`, and it works client-side: Claude requests a file operation, and the application runs it against storage the developer owns. Retention of those files is therefore under his control. A periodic job that deletes files not accessed in a long time handles the stale clue lists.

This arrangement, client-side memory storage where the developer controls data retention, is also the detail attached to the tool's zero data retention status. That status is Eligible, with restrictions that apply to Covered Models, for `/v1/messages` with the `memory` tool.